An operations lead asks her search tool which vendors are connected to an incident, and it returns documents that each hold one piece of the answer. No file states the whole chain, and RAG retrieval won't link the facts for her. What fits is a knowledge graph, with entities as nodes and typed relations as edges, built as in the Claude Cookbook guide "Knowledge graph construction with Claude".

The guide names multi-hop reasoning as the payoff: answering questions that require chaining facts that never appear together in a single document. Its example is "Which locations are connected to people who flew on Apollo 11?" To get there in Python, it extracts entities and relations with `claude-haiku-5-5`, merges name variants with `claude-sonnet-5-5`, builds a NetworkX graph, and hands a serialized subgraph to `claude-sonnet-5-5` to answer the question.